**Q: In Claude for Manufacturing, does a skill save the records first or publish the dashboard page first?**

A: That depends on whether the dashboard exists, and the plugin's live-dashboard rules choose the order that loses the least on a failure. For an existing dashboard, the skill calls `read` on it, runs `query` on the history, uses `set` to write this run's records, then computes and publishes. Should the publish fail, the history is already stored and the next run renders it. On the first run the order flips: the skill publishes first, since the database belongs to the artifact and there is nowhere to write until the artifact exists, and then uses `batch` to write the records against the new URL.